The single-cell-rna-qc skill, which lets Claude perform quality control on single-cell RNA-seq data, is designed for four kinds of users: bioinformaticians, computational biologists, single-cell genomics researchers, and data scientists. What they have in common is that they work with single-cell RNA-seq data and need to assess its quality quickly without writing code from scratch.